**`unset ANTHROPIC_API_KEY` to return to a Claude subscription**

This shell command makes Claude Code fall back to an active Claude subscription:

```bash
unset ANTHROPIC_API_KEY
```

It's needed because Claude Code uses an API key found in the environment once you approve it, even when you also have a subscription. If the key belongs to a disabled or expired organization, authentication can fail. Afterward, run `/status` to confirm the active method; when both a login and an API key are configured, it marks the credential that isn't in use.